A publisher is making its backlist of novels searchable by passage. The developer read that his chosen model, Voyage AI's `voyage-context-4`, handles 120,000 tokens, so he plans to cut a 90,000-token book into pieces himself and send them all in one call.

That plan exceeds the limit for his setup. `voyage-context-4` and its previous generation, `voyage-context-3`, are contextualized chunk embedding models, which produce a vector for each piece of a document while capturing full document context. They come from Voyage AI by MongoDB, the provider that Anthropic's embeddings guide covers because Anthropic has no embedding model. Both are called with `contextualized_embed()` in the `voyageai` Python package.

The 120,000-token context length of both models applies only when `enable_auto_chunking` is set to `true`. Otherwise, the total number of tokens across all inputs cannot exceed 32,000. He can turn the setting on, or keep each call's combined inputs within 32,000 tokens.